**What to ask for to get a fully cited diligence summary**

For a diligence summary in which each entry cites both a source document and a section, tell Claude to work through the whole connected data room in order. It should read all the documents and sort them by type. From the material contracts, it should pull five things: counterparty, term, change-of-control, assignment, and consent provisions. It should then flag material issues and write the summary with those citations. Together these instructions form the recommended M&A diligence prompt for Claude Cowork.